**`SSH key not accepted` in Claude Desktop**

`SSH key not accepted` means that the remote machine refused your login from Claude Desktop. `Check your username and SSH key for <host>`, where `<host>` is the machine's name, means the same. Fix it in the connection's settings. Set **SSH host** to whatever you type after `ssh` in a terminal, either `user@hostname` or a name from `~/.ssh/config`. Set **SSH key (optional)** to any key file that you pass with `-i`. If the machine still refuses, contact its administrator.